**My request has both web search and web fetch. Search-based statements carry citations, fetch-based ones don't. Bug?**

That's the expected default. The two tools treat citations differently: web search always has them enabled, while web fetch makes them optional and starts with them off. Claude can cite specific passages from a fetched document only after you opt in on the web fetch tool definition in your Messages API request:

```json
{
  "type": "web_fetch_20250910",
  "name": "web_fetch",
  "citations": {
    "enabled": true
  }
}
```

The value is an object with an `enabled` field. This option belongs to the Messages API tool; on Claude Managed Agents, web fetch is part of the agent toolset and comes without the `citations` setting.